An intercepted authorization code is not enough to get tokens from the Zoom OAuth server when the app uses PKCE (Proof Key for Code Exchange). Exchanging the code also takes the `code_verifier`, a random value that the app created and kept secret. Since an attacker lacks it and has no way to generate a matching one, the exchange attempt is rejected. This explanation comes from the PKCE guide in the partner-built Zoom plugin, hosted in Anthropic's anthropics/knowledge-work-plugins repository.